**Typed Python codebase. What do the imports, `tools` list and request look like for Claude's async tools?**

Async tools let you answer a slow call with `"status": "running"` and send its result later. They use the regular Messages API call and need no beta header of their own. The types come from `anthropic.types`. The `tools` list holds an ordinary custom tool definition plus the wait tool, which Claude calls when it has nothing to do or say until a result arrives.

```python
import anthropic
from anthropic.types import ContentBlock, MessageParam, ToolResultBlockParam, ToolUnionParam

client = anthropic.Anthropic(max_retries=10)
tools: list[ToolUnionParam] = [
    {
        "name": "run_tests",
        "description": "Run the test suite of one package. A run takes minutes.",
        "input_schema": {"type": "object", "properties": {"package": {"type": "string"}}, "required": ["package"]},
    },
    {"type": "wait_20261101", "name": "wait", "max_wait_seconds": 600},
]
messages: list[MessageParam] = [{"role": "user", "content": "Run the tests of the api package and tell me what failed."}]
response = client.messages.create(model="claude-opus-5-6", max_tokens=16000, tools=tools, messages=messages)
```